**Q: Tracing newbie here. I want to label a Claude request with the ID of the support thread it belongs to. Is that a field in the message params in the Go SDK?**

For OpenTelemetry tracing, the Anthropic Go SDK takes a conversation ID as a request option, separate from the params. Pass `option.WithOpenTelemetryConversationID` after `params` in the call:

```go
message, err := client.Messages.New(ctx, params, option.WithOpenTelemetryConversationID("conv_42"))
```

Replace `"conv_42"` with your support thread's ID. Passed this way, the option attaches the conversation ID to that one call, so you supply it again on each `client.Messages.New` call that should carry it. Calls for other threads can use the same client with their own IDs.